**Q: Our codebase has a great reputation and has been audited many times over. Surely the Claude Security plugin's attack surface stage will treat it as clean and go easy on it?**

It will not. The Default Attack Surface Reduction stage, stage 1 of the attack-surface-analysis skill in Anthropic's Claude Security plugin for Claude Code, states that heavily audited, high-quality codebases still ship default-reachable code that nothing in a default install uses. Default-reachable code is code that can be reached in the default configuration. The stage tells Claude to assume that the target contains such code too, "regardless of its reputation." A strong audit history is therefore not a reason for Claude to skip the search for reachable but unused code.